Where do the name and the explanation go? That is what Yuki asks while turning a Ruby weather lookup into something an AI assistant can use. So far she has documented it only in code comments.

With the Ruby SDK for the Model Context Protocol (MCP), a tool class describes itself through class-level declarations such as `tool_name`, `title`, `description`, `annotations` and `input_schema`. They sit in the body of a class that subclasses `MCP::Tool`:

```ruby
class GetAlerts < MCP::Tool
  tool_name "get_alerts"
  title "Get Weather Alerts"
  description "Get weather alerts for a US state."
  annotations(read_only_hint: true, destructive_hint: false,
              idempotent_hint: true, open_world_hint: true)
  input_schema(
    properties: { state: { type: "string", minLength: 2, maxLength: 2 } },
    required: ["state"]
  )
end
```

The annotations are behavior hints for the host, and `input_schema` defines the arguments, here a required two-letter `state`. Yuki still needs to add a `call` class method holding the logic.